**My script calls `claude -p --worktree` and the worktrees are piling up. I thought Claude Code tidied those on exit?**

Not for this kind of run. `claude -p` runs once and exits, and with `--worktree` it exits without asking about the worktree, so cleanup is your job. Remove each one with git:

```bash
git worktree remove <path>
```

Git may refuse because the worktree is locked. In that case, unlock it first and then remove it:

```bash
git worktree unlock <path>
git worktree remove <path>
```

The behavior you had in mind applies when you exit an unnamed worktree session: Claude Code can remove a worktree it created with git if `git status` is clean and there are no new commits, and otherwise it asks.